Having a second model take over a refused request became an opt-in feature on June 9, 2026, the day Claude Fable 5 launched. Cost for the re-run follows the pricing of whichever model handles it as the fallback. Batch jobs were left out, because the Message Batches API had no support for it; the beta covered the Claude API and Claude Platform on AWS. The parameter that turns this behavior on is `fallbacks`.